The List Project Tag Values endpoint of the Claude Admin API has three error codes of its own, each reported in `error.details.error_code` of the response body:

- `cmek_key_disabled`, with HTTP status 400
- `tag_key_not_list`, with HTTP status 400
- `sandbox_egress_restricted`, with HTTP status 403

It can also return the general HTTP errors, as any method can. The endpoint lists a project tag key's values and is in beta for eligible Claude Enterprise organizations.